**From a portfolio question to a ranked report**

"Look at NVDA, AMD and MU — rank them by margin durability and tell me where inventory is building." A question like this, asked on the Claude Managed Agents research desk, sets off a fixed sequence: memory read by the head of research, custom tool call, idle at `requires_action`, one analyst session per ticker from the server, validated scorecards as the tool result, then a ranked report in that conversation. Follow-ups that need only memory trigger no dispatch, and the chat survives a closed tab because the browser never held it. This is Act 5 of the research-desk workshop in Anthropic's cwc-workshops repository.